After a Claude API Message Batch has ended, a Ruby program still has to fetch what each request produced. A developer might guess at `client.messages.batches.results`, but the Ruby SDK doesn't define that method. The output is read by passing the batch ID to `results_streaming` and iterating over the entries it returns.

```ruby
batch_id = batch.id
client.messages.batches.results_streaming(batch_id).each do |entry|
  result = entry.result
  puts result.type
end
```